**Q: I set `validate_token_resource` to `True` on my Python MCP server, so the SDK checks the token's audience for me now. Can I delete `audience=` from `jwt.decode`?**

Keep it. In the Model Context Protocol (MCP) Python SDK, `validate_token_resource` never inspects the token. It compares two values that you supply: the `resource` on the `AccessToken` your verifier returns, and `resource_server_url` in `AuthSettings`. If they differ, the SDK refuses the token. When your verifier fills in `resource` from a constant, as the MCP authorization guide's example does, that comparison says nothing about who the token was issued for. The `audience` argument of PyJWT's `jwt.decode` is what checks that.

Check your version as well: the setting requires SDK version 2.2, and earlier versions ignore it.